Yoti and Persona are the third-party age verification providers that Anthropic uses for Claude, its consumer product. When a Claude user has the option to verify being 18 or over, for example after Anthropic's safety systems detect that the user may be under 18, the verification is done using one of these two providers.